**Just connected Meeting.ai to Claude and I'm staring at an empty chat box. What sort of things do people ask it to do?**

The Meeting.ai connector listing in the Claude marketplace offers several sample requests. One is preparation: "Brief me before my 3pm sync, find what we decided about pricing in last week update". Another is a recap: "Summarize the decisions and action items from my last meeting". The listing also suggests having Claude create a slide from the decision made in yesterday's project standup meeting. For correspondence, it gives "Draft the follow-up email for my last client meeting, with decisions, owners and next steps". These requests draw on the meeting notes that your Meeting.ai account can access.